# Worked Example: A Fitness Trainer Uses ChatPlace's Virale

Consider a fitness trainer who runs a solo business on Instagram. ChatPlace's team saw access as a failure of AI for people like her: the tools that could in theory help required extensive prompt engineering, which most creators had no time to learn. "Few people understand how to do this well," said CEO Ilia Pankratov of the coaches, nutritionists and beauty bloggers his company serves. The steps below follow the capabilities described in Anthropic's ChatPlace case study.

**Step 1: Ask about the audience.** The trainer writes to Virale, the content agent ChatPlace built with Claude Code: "research my audience, what are their main pain points?" She receives a structured breakdown by audience segment. It is derived from actual subscriber interactions rather than templates, because Virale's memory accumulates real data from audience conversations, automation interactions and content performance. A longer-connected account yields more precise intelligence.

**Step 2: See what works now.** Virale scans live Instagram data in her niche, language and country to find what is performing this week.

**Step 3: Produce and publish.** Niche research, script writing, cover image generation, chatbot creation and publication to Instagram all happen in one conversation. The same workflow used to need five separate tools and several hours.

**Step 4: Follow up through Claude.** ChatPlace also built an MCP connector, a link that lets Claude act directly inside Instagram. The trainer can ask Claude to analyze content performance, research her audience or build an automation. These actions execute on her live account.